Revenue that a marketing channel says it produced is that channel's claim about what it drove, and Claude, working as a merchant agent, is told to present it that way. The caveat gets spelled out in the cases where it would alter the conclusion drawn from the numbers. This handling of attributed revenue is set by the `marketing-campaigns` skill in the Claude Commerce Agents repository, anthropics/commerce-agents.